**The unit for a refusal retry budget: the request**

A retry budget limits how often an application tries again after the Claude API returns `stop_reason: "refusal"`, the mark of a safety classifier's decline. Set that budget for each request, not for each user turn. A single user turn can produce several refusals, for example one from an agent's own request and more from the requests of its subagents, so a turn doesn't correspond to a single refusal.